**Closing the largest gap in openshell-policy**

By its authors' account, the largest gap in the openshell-policy design in claude-quickstarts would close if the ceiling check bound all writes to a sandbox's policy. Today a person's `rule approve` or `policy update` at the NVIDIA OpenShell gateway applies at once without a proof. Moving the check to the gateway would cover those commands as well. The feature named for this, shipped in OpenShell 0.1.2, untested in the reference so far and next in line for a prototype, is gateway interceptors.